Thirty-one days is the longest period that a Claude Enterprise cost or usage report covers when no end of the range is given. A request sent in June that starts on March 1 ends 31 days later, on April 1. A request that starts 10 days ago ends at the current time, which comes first. That is how the Claude Enterprise Analytics API fills in an omitted `ending_at` from `starting_at`. The defaulted range may run past the response's `data_refreshed_at` timestamp and include incomplete data.